**Q: My account data lives in a few loose files: a CSV of usage, a Word doc with the plan, survey results. How do I get Claude Cowork to use them, and where does its write-up end up?**

Give Claude Cowork a working folder. Drag the files you'll use for account tracking, such as the usage export, the success plan and the latest NPS responses, into one folder on your machine, then point Cowork at that folder. For example, a folder named `Accounts / Northwind / health` might hold `usage-export-apr.csv`, `success-plan.docx` and `nps-responses-q1.csv`. Cowork reads from the folder and writes the account health summary back to the same place.